Priya runs product at a language-tutoring company and wants software that listens to live Zoom lessons and produces a running translation while people are still talking. Reading a report afterwards would be too late for her students.

The guide "Retrieve Meeting Details and Subscribe to Events", part of the partner-built Zoom plugin in the anthropics/knowledge-work-plugins repository, points her to Pattern 4: REST API + RTMS, described as bot-based real-time media plus events. The guide lists it for AI transcription, translation and sentiment analysis, meeting recording bots, real-time processing of audio and video streams, and compliance monitoring.

It fits because RTMS delivers the media itself while the meeting runs. The pattern chains two plugin skills in order, `zoom-rest-api` → `rtms`: the first fetches the meeting details, and the second handles the live stream.